Kwame runs a small directory site that republishes listings of Model Context Protocol (MCP) servers for data analysts. He has four complaints written down: the upstream catalog was slow one morning, a field in the server description format confused him, an API response surprised him, and he wants downstream directories like his to be better supported. He assumes that four separate teams are involved. All four topics belong to one body, the MCP Registry Working Group. It owns the registry service, the `server.json` schema that describes servers, the registry API specification, and the sub-registry ecosystem, meaning the downstream registries that further distribute server metadata. His directory falls into that last category. The group's Discord channel is `#registry-dev`, and the service's repository is modelcontextprotocol/registry.